**Calling Claude and reading tagged output in the orchestrator-workers recipe**

Two operations recur in the Python code of the Claude Cookbook orchestrator-workers recipe of December 19, 2024: getting text back from Claude for a prompt, and pulling content out of XML tags by regex. The recipe's `util.py`, which takes the API key from the `ANTHROPIC_API_KEY` environment variable, covers them with `llm_call` and `extract_xml(text, tag)`. By default `llm_call` has an empty `system_prompt` and uses the model `claude-sonnet-5-5`.

```python
orchestrator_response = llm_call(orchestrator_input, model=self.model)
analysis = extract_xml(orchestrator_response, "analysis")
```